The `multiagent` field in a Create Agent request body (`POST /v1/agents`, Managed Agents beta of the Claude API) takes an object. In Anthropic's example request, the object has the type `multiagent_20261001` and a nested `workflows` object whose `type` is `enabled`. Together, those values turn on multiagent workflows for the agent being created.

```json
"multiagent": {
  "type": "multiagent_20261001",
  "workflows": {
    "type": "enabled"
  }
}
```